**Q: Yesterday Claude could search my Outlook and SharePoint in Claude Desktop. Today it tells me it can't reach them, even in a brand-new chat. Doesn't a new chat reset everything?**

A new chat doesn't turn the Microsoft 365 connector back on. When Claude says it can't reach Outlook, OneDrive, SharePoint, or Teams, you either disconnected the connector or switched it off in an earlier chat, and it remains off in later chats until you turn it on yourself. In Claude Desktop, go to **Plugins > Connectors** (on earlier versions, **Customize > Connectors**) and select **Connect** if that option shows. Then start a new chat, open the **+** menu, and turn on **Microsoft 365**.